**Q: Curious why the `journaled` helper writes a `.tmp` file first instead of just overwriting the JSON. Is that necessary?**

It makes the update atomic. In the Claude API orchestration-mode example (Python), `journaled(prompt, compute)` stores subagent results in a local JSON journal so reruns can resume. The write looks like this:

```python
_journal_lock = threading.Lock()

with _journal_lock:  # fan-out writes from many threads
    journal = _load_journal()
    journal[key] = result
    temp = f"{JOURNAL_PATH}.tmp"
    with open(temp, "w") as file:
        json.dump(journal, file)
    os.replace(temp, JOURNAL_PATH)  # atomic on POSIX and Windows
```

Two mechanisms are at work. The `threading.Lock` is there because the fan-out writes from many threads, so only one reloads and updates the journal at a time. Dumping to the temporary file and swapping it in with `os.replace` replaces the journal in one atomic step on both POSIX and Windows.